A community manager, Ifeoma, would like her bot to acknowledge new reports in Linear with a thumbs-up rather than a written reply. She is unsure whether to send the picture character itself or some name for it.

According to the linear-api skill's reference in Anthropic's claude-tag-plugins repository, the Linear GraphQL API adds reactions with this mutation:

```graphql
reactionCreate(input: {commentId | issueId | projectUpdateId, emoji})
```

The target is a comment, an issue or a project update, identified by `commentId`, `issueId` or `projectUpdateId`. The `emoji` value is the shortcode, so a 👍 is sent as `"+1"`. Ifeoma's bot passes the report's `issueId` together with `"+1"`. If a reaction needs to come off later, `reactionDelete(id)` removes it.